# Troubleshooting: a live artifact can't use the camera in Claude Desktop on 3P

**Background.** Live artifacts are interactive pages that Claude saves on the device in Claude Desktop on third-party (3P). They can reach the camera and the microphone only when an administrator allows it. A live artifact with that access can save what it captures or send it to Claude.

**Check these in order:**

1. **The key.** `artifactsDeviceAccessEnabled` must be `true`. It is off until someone sets it.
2. **The version.** The key requires Claude Desktop 20.3155.0 or later, so update devices before setting it.
3. **The user's answer.** Claude Desktop asks before a live artifact first uses the camera or the microphone. A user who declined can change that under **Permissions** in the live artifact's **⋯** menu.
4. **A restart on Windows.** There, the camera works from the next start of Claude Desktop after the app has received the key.
5. **A console setting on Windows.** The camera doesn't work while **Keep only your organization ID and restrictions on disk** is on in the Enterprise Admin Console.

**Related report: "Windows asked for the camera, and I only picked a microphone."** This can happen because the key is on. Windows can ask the user to let Claude use the camera when the user merely chooses a microphone in Claude Desktop, for example to dictate a message.

**Editing the page from Code.** In version 20.10192.0 or later, Claude can make and change live artifacts in Code sessions that run on the user's computer, including ones made by a chat or task. In **Manual** mode, expect an approval before Claude makes one there, and before its first change to one that it hasn't saved in that session.